# `allow` rules for synced skills in the `anthropic-skills` namespace

A skill `allow` rule in Claude Code is matched only against the skill's own name and the name in Claude's invocation. Approving a skill synced from claude.ai without a prompt therefore takes a rule with the name that its `Use skill` prompt shows. In the reserved `anthropic-skills` namespace, `Skill(anthropic-skills:pdf)` approves the synced `pdf` skill and `Skill(anthropic-skills *)` approves every synced skill there. `Skill(anthropic *)` doesn't cover `anthropic-skills:pdf`, because a prefix outside the namespace doesn't match the names inside it.